**The correct MCP tunnel has revoked your install's CA: what now?**

Immediate replacement is the answer when the tunnel you meant to use shows your install's certificate authority (CA) as revoked. An Owner can find this under **Certificates** while a Claude Enterprise MCP tunnel's domain or ID is being corrected on an install whose server certificate setup issues (research preview tunnels: release 3.0.0 and up). Replace the setup-created CA, and write down the fingerprint it had. Comparing fingerprints with the wrong tunnel's installs and revoking credentials there are both done with that old CA fingerprint.